**Planning exercise: budgeting MCP tunnels across three workspaces**

A company on Claude Platform runs three workspaces, which are compartments of one organization: Support, Research and Billing Tools. Support has four active MCP tunnels, Research has five, and Billing Tools has one. Research asks for two more.

**Step 1: count at the right level.** An engineer working in Research opens the **MCP tunnels** list in the Claude Console, sees five entries and concludes that five slots remain. The list shows only the current workspace's tunnels, and the MCP server picker for Claude Managed Agents filters in the same way. The cap of 10 active tunnels, however, covers the entire organization. The true total is 4 + 5 + 1 = 10, so no room is left.

**Step 2: see why the intuition fails.** Many things stop at the workspace boundary. Apart from organization-level calls such as Admin API requests, a request runs in one workspace and can access only what is in it, including Files API files, Batch API Message Batches and Skills API Skills. A tunnel is likewise created in one workspace, yet the number allowed is shared. A fourth workspace would not add slots.

**Step 3: decide who acts.** Making room means changing tunnels that other teams use. In the Console, that requires the admin organization role. The Research engineer holds the organization developer role, which permits viewing tunnels there but not altering them.

**Step 4: pick the credential for automation.** If the company scripts tunnel management, an API key is the wrong credential. The job needs an access token with the `workspace:manage_tunnels` scope, obtained through Workload Identity Federation.